**Claude Code in Claude for Government: available? Inside the boundary?**

Yes on both counts. Anthropic now includes Claude Code in the Claude for Government Desktop app, and both its sign-in and its inference run through the FedRAMP High boundary. Claude for Government is Anthropic's FedRAMP High authorized product. It runs in the Claude Desktop app, offering Chat and Claude Code, and connects to a dedicated government environment inside Palantir's FedRAMP High boundary. A developer at an agency using Claude for Government therefore reaches Claude Code from the Desktop app, and the login and the model requests go through that authorized boundary.